**Migrating beta telemetry destination code to Anthropic Python SDK 2.22.0**

Telemetry destinations became usable outside beta in the Anthropic Python SDK on 2026-12-16, and version 2.22.0 removed deprecated fields from the beta resource so that the two matched. The beta resource also stopped sending a beta value by default. After a delete, code should read `telemetry_destination_id`, which replaced `id` in the API's response. Delivery status moved one level down: `last_success_at`, `last_error` and `last_error_at` left the top of `delivery_health` for `delivery_health.traces`.

```python
destination.delivery_health.last_error         # old location
destination.delivery_health.traces.last_error  # new location
```